**Building a morning dashboard of how many requests carry a customer's user profile ID. Can I trust the most recent hours?**

Not fully. Data in the usage report of the Usage and Cost Analytics API, which is in beta, typically appears within 4 hours and can take up to 24 hours, so the latest hours may be incomplete.

Widening the window brings its own problems. A long range can time out, and it counts traffic from before you began sending user profile IDs (the `uprof_` values that attribute requests to end customers). Use a short, recent range, such as one day, with `group_by[]=user_profile_id`, `limit=1000`, and no `time_bucket_width`. This measurement works on the Claude API and Claude Models on Google Cloud (Anthropic managed).